**The Task tool's `mode` parameter (deprecated)**

`mode`, a parameter of the Task tool in Claude Code, was deprecated in version 2.1.212, released July 17, 2026. From that release the parameter was ignored, so supplying it had no effect on a subagent. Subagents instead inherited the permission mode of the parent session by default.